**`enabled` on the `bash` and `edit` tool blocks**

`enabled` is an optional Boolean on both the `bash` and `edit` blocks under `tools.agent_toolset_20260401.configs`, in the Anthropic Terraform provider's `anthropic_beta_agent` resource. It sets whether the tool is enabled and available to Claude. The value overrides the setting in `default_config`, the default configuration applied to all tools in the set.

```terraform
tools = [{
  agent_toolset_20260401 = {
    configs = [
      { bash = { enabled = true } },
      { edit = { enabled = false } },
    ]
  }
}]
```